**Research-connector pre-flight in the claude-for-legal worker-classification skill**

The research-connector pre-flight is a check that the worker-classification skill in Anthropic's claude-for-legal repository runs before emitting its analysis. Claude checks whether a legal research connector is reachable for the session: Westlaw, CourtListener, or any firm-configured research MCP. If no connector returned results during test research, or none is configured at run time, that goes in the **Sources:** line of the reviewer note. Individual citations keep their inline `[model knowledge — verify]` tags, and a standalone banner above the output is not to be emitted.